**Setting up our non-EFS workspace for customers who don't qualify. Does the storage choice matter there, or can I pick anything?**

It matters for some models. On Claude Platform, customers who aren't eligible for Enterprise Frontier Safeguards (EFS) are served from a separate workspace with EFS off and Human Review on. In that workspace, any model that requires 30-day data retention needs the **Anthropic managed** card. That card is the Claude Console's option for storage that Anthropic runs. Check which models those customers will call, and if any of them carries the 30-day retention requirement, use **Anthropic managed** for the workspace.